**How to add Strava to Claude and what to use it for**

1. **Find the listing.** Open the Strava page in the Claude marketplace on claude.com. Beneath the name Strava is the description "Analyze, summarize, and explore your Strava data".

2. **Read the tool list.** The Strava listing has a "Tools" heading with eight names under it, in this order:

   - `health`
   - `get_athlete_profile`
   - `list_activities`
   - `get_athlete_zones`
   - `get_activity_streams`
   - `get_activity_performance`
   - `get_club_info`
   - `get_gear`

3. **Add it.** Select the "Add to Claude" link on the listing. The link opens in a new tab.

4. **Ask about your performance.** The listing's stated promise is: "You'll be able to ask questions about your Strava performance." The description's three verbs, analyze, summarize and explore, indicate the kinds of work it is meant to do with your Strava data.

5. **Choose a purpose.** According to the listing, the Strava integration can help you spot training patterns, it can suggest improvements, and it can cheer you on. A user who wants to know what recurs in their training is making the first kind of request, one who wants advice on what to change is making the second, and one who wants encouragement is making the third. The listing also leaves room for other uses that a user thinks of.